Dana runs the identity team at an agency and is used to pointing each desktop application straight at the agency's identity provider. Reviewing the Claude Desktop profile for the Claude for Government rollout, she suggests adding the provider's sign-in details to it.

Those keys should stay unset. Keys for a separate sign-in provider, such as `bootstrapOidc` and `inferenceGatewayOidc`, do not work with Claude for Government, because Claude Desktop cannot be connected directly to the agency's identity provider.

Sign-in goes through the Claude for Government host named in `bootstrapUrl` instead. A user chooses **Sign in with your organization**, and the app shows a pairing code and opens the host's sign-in page in the default browser. That page asks for the agency email address and sends the browser to the sign-in service and on to the agency's identity provider.